**Q: My parser crashed on `models` being null in `GET /v1/organizations/rate_limits`, and a colleague in another organization sees a different model list than I do. Is the Claude API misbehaving?**

Both results are expected. The `models` field lists the model names, aliases included, that an entry's limits apply to. It is `null` whenever `group.type` is something other than `model_group`, so entries of type `batch`, `token_count`, `files`, `skills` and `web_search` have no array there. Check for `null` before iterating. As for your colleague, the list covers the models that the calling organization has access to, so two organizations can see different names for the same model family.